After sending a prompt to a Claude Managed Agents session, a developer at the shell usually wants to read the words exchanged rather than full event payloads. Anthropic's `ant` CLI can list the session's events and extract one field from them without `jq`:

```sh
ant beta:sessions:events list --session-id "$SID" --transform 'content.0.text' -r --format json
```

The session is chosen with `--session-id`, and the extraction is written as a GJSON path. The combination to remember is `ant beta:sessions:events list` with `--transform 'content.0.text' -r --format json`.